The `https://` prefix belongs on every URL you pass to `/plugin marketplace add` in Claude Code; for SSH, use the `git@host:path` form. Without either, an address like `gitlab.example.com/your-group/your-marketplace.git` is read as GitHub `owner/repo` shorthand, and Claude Code rejects it. The working version of that address is:

```text
/plugin marketplace add https://gitlab.example.com/your-group/your-marketplace.git
```